A consultant was asked to audit an entire codebase for inconsistent error handling. His first method was to ask Claude Code the same question several times and compare the answers in a spreadsheet, trusting the findings that matched.

Dynamic workflows in Claude Code do that comparison at scale. A dynamic workflow is a script that runs many subagents, which are delegated Claude workers, and cross-checks their results. It fits jobs that outgrow a handful of subagents or need more than a single pass, such as a codebase-wide audit.

He has two ways to begin. He can run a bundled workflow, or he can have Claude write one that runs many subagents and verifies their findings against each other. He can then follow the run with `/workflows`, which shows its phase and how many agents have finished. Running many subagents multiplies token usage.